The developer of a brewery's stock management tool has always assumed a simple rhythm: the agent asks a question, everything stops, someone answers, and work resumes. Her safety checks rest on that pause. She now wants the agent to keep counting kegs while the owner considers a large hops order.

Async tools in Claude Managed Agents behave this way. Managed Agents is in beta, under the header `managed-agents-2026-04-01`. With async tools, the agent calls its tools from scripts, so other work can run while one call waits on a person or on the application. The keg count continues while the question about hops stays open.

Her old assumption no longer protects anything, because an approval holds only one call. The order needs its own guard: `always_ask` on the tool that performs the action, or an approval check in her code that places the order.